Three mobile and desktop developers at a fitness company each ask their backend engineer for their own way to authorize users into in-app Zoom classes. He suspects separate endpoints would leave the apps disagreeing about who gets which role.

The partner-built Zoom plugin for Claude addresses this in its "Native Meeting SDK Multi-Platform Delivery" use case, which covers embedding the same meeting capability on Android, iOS, macOS and Unreal. Step one of its typical flow reads: "Standardize server-side signing and role policy once." The signing happens on the server, and the role policy is settled a single time for all platforms, before any platform-specific work begins. This matches one of the stated reasons to use the flow, which is the need for consistent auth/signature and role policy across platforms. The engineer builds one shared approach, and every client uses it.